**Q: Who can switch on Claude's Code Review for our repos, and where is the setting?**

An Owner of your Claude organization does it. Code Review, Anthropic's managed pull request review service for Team and Enterprise plans, has its own Code review section in the Claude Code admin settings. The "Allow code review" switch there starts the setup.

The Owner then installs the Claude GitHub app, picks which repos it watches, and decides when reviews run.

One catch involves GitHub permissions. If your Claude organization's Owner isn't also an owner of the GitHub organization, someone who does own the GitHub organization has to install and link the app first.